The Zoom Team Chat skill (`build-zoom-team-chat-app`) from the partner-built Zoom plugin indexes four examples under Advanced Integration. LLM Integration is described as integrating Claude/GPT. Scheduled Alerts pairs cron with incoming webhooks. Database Integration stores conversation state, and Multi-Step Workflows handles complex user interactions. They sit alongside the skill's other example groups, which cover authentication, basic operations and interactive features.